Two engineers at a cookbook publisher disagree about a nightly job that reformats recipes with the Claude API. Every request begins with the same long house style guide. One engineer wants to keep reusing that shared opening cheaply, the other wants to queue the whole job for the half-price rate, and both assume that they must pick one.

They can have both. Prompt caching bills the repeated style guide as cache writes and cache reads, and batch processing takes 50% off every token in the request, including those cache reads and writes. The discounts stack, so the team leaves caching on and submits the recipes as a batch.

Their cost estimate needs one caveat: cache hits inside a concurrent batch are best-effort, so some requests may miss the cached style guide. Batch results also come back asynchronously within 24 hours, which suits a job that nobody is waiting on.